In Anthropic's claude-for-legal repository, the law-student plugin's `cold-start-interview` skill re-reads the student's answers before saving a profile, and it has a rule for contradictions. Its example is a student who claims to be a "drill-me" learner, meaning someone who wants to be questioned and pushed back on without being given the answer, but who also says "I panic under pressure." The skill tells Claude to surface both answers and ask which of them governs the default learning style.